**Q: Checking my understanding of plugin-dev's slash command doc comment: PURPOSE is the "why" and USAGE is the "how to type it". Right?**

That's right. The `documentation-patterns.md` reference in the plugin-dev plugin's command-development skill recommends an HTML comment with headed parts inside each Claude Code slash command file. PURPOSE explains why the command exists: the problem it solves, its use cases, and when to use it versus when not to. USAGE gives the basic syntax, meaning the invocation pattern, which arguments are required and which optional, and the default values. The template shows them this way:

```markdown
PURPOSE:
Detailed explanation of what this command does and why it exists.

USAGE:
  /command-name arg1 arg2
```